The ToolUniverse extension, which gives Claude access to 600+ vetted scientific tools, is installed by an individual Claude user in five steps:

1. Download the Claude Desktop App.
2. In the app, navigate to Settings > Extensions.
3. Click "Browse extensions".
4. Click "ToolUniverse".
5. Click "Install".

In a Team or Enterprise organization that uses the Desktop Extension Allowlist, an Organization Owner first has to add ToolUniverse for the team.